**Q: I'm building an app on the Masjidbox API and I keep hopping over to a browser tab to check the documentation. Someone told me the Masjidbox plugin for Claude can help with that too. Did they have it right?**

A: They did. The Masjidbox plugin, listed in the Claude marketplace, lets developers who build on the Masjidbox API search the API's docs from their editor. That feature sits alongside the plugin's other job, which is finding a masjid (mosque) by name or near a place and reading its prayer times, jumu'ah times, details or donation campaign. The plugin is read-only and needs no account.